A freelance developer named Idris has two jobs waiting on a client's booking app. One is a new cancellation option that touches several files. The other is a crash he cannot locate, known only from an error in a customer's screenshot.

Claude Code, Anthropic's AI-powered coding assistant, covers both. For the cancellation option, Idris explains in plain language what he wants. Claude Code works out an approach, writes the code across the files involved, and verifies that the result works. For the crash, he pastes in the error message, or simply describes the symptom if he has no message to paste. Claude Code then follows the problem through the codebase, finds the root cause, and implements a fix.